**`client.beta.sessions.create`**

`client.beta.sessions.create` in the Anthropic Python SDK creates a Claude Managed Agents session. The call binds an agent (the reusable model, prompt and tool config) to an environment (the container template), mounts the listed files and starts a fresh container. The agent is referenced by both `id` and `version`, the environment by `environment_id`. Below, `env`, `agent` and `calc_file` are objects returned earlier by the environment, agent and file upload calls.

```python
session = client.beta.sessions.create(
    environment_id=env.id,
    agent={"type": "agent", "id": agent.id, "version": agent.version},
    resources=[
        {"type": "file", "file_id": calc_file.id, "mount_path": "calc.py"},
    ],
    title="Get the tests green",
)
```